**Q: There's a preset in Playground concept maps that strips the view down to top-level concepts, isn't there?**

Yes, it is called "Zoom out". The concept-map template of the playground skill, part of the Playground plugin in Anthropic's anthropics/claude-plugins-official repository, has Claude add two presets when it pre-populates a map for a codebase or domain. "Zoom out" hides the internal nodes and shows only the top-level ones. The other preset is "Focus on [layer]", where the bracketed word is a placeholder for a layer of the map, and it highlights the nodes in that one area. The two work differently: the first hides nodes, and the second highlights a group of them.